**A Bundle edit that spans two GitHub organizations**

When one edit changes a Claude Tag Bundle's access in two GitHub organizations, the Activity Feed event holds two items in `github_access_changes`. Each reports write access by name (`repos_added`, `repos_removed`) and by GitHub ID (`repo_ids_added`, `repo_ids_removed`). If the edit added or removed an `owner/*` entry, that item lists no write access changes, so compare `previous_access_mode` with `access_mode`, reading `all` as `owner/*`. The event is `ccr_agent_proxy_profile_updated`, and its `updated_fields` includes `github_installation_permissions`. Claude Enterprise organizations alone have the beta Claude Tag API.